A data analyst at an electronics assembler finds that part numbers in one export have lost their leading zeros. Before proposing a cleanup, he wants to know how many records would match if the zeros were restored. Does he have to approve the cleanup just to see that number?

In Claude for Manufacturing he does not. The plugin's `approval-gates.md` file puts it this way: "Computing a figure is not applying a fix." Counting how many records would join under a normalization, such as restoring those zeros, needs no approval. Joining them does.

He can ask for the count first and judge whether the fix is worthwhile. The join itself falls under the plugin's rule that nothing is applied without a yes, and that yes covers only what he has been shown: the rule, its count and its example rows.